On Tomás's internal dashboard, a case that Anthropic closed an hour ago sits far down the list because it was sent long before the others. He wants recent activity at the top and is about to re-sort the rows in the browser.

The sort is available in the request itself. The Claude API's beta List Review Cases endpoint (`GET /v1/compliance/review/cases`), which lists cases about flagged messages, takes `order_by`. Its default, `created_at`, sorts by when Anthropic sent the case, and `updated_at` sorts by when the case last changed. Results are sorted by that field and then by `id`. The `order` parameter sets the direction: `desc` is newest first and the default, and `asc` is oldest first.

```bash
curl "https://api.anthropic.com/v1/compliance/review/cases?order_by=updated_at&order=desc" \
    -H 'anthropic-version: 2026-10-21' \
    -H "Authorization: Bearer $ANTHROPIC_API_KEY"
```

An Admin API key with the `read:compliance_review_cases` scope can call it.